**What's the smallest change that makes the Claude Messages API try another model when a request gets refused?**

Add two things to the request: the `fallbacks` field and the `server-side-fallback-2026-07-01` beta. Together they enable server-side fallback, a beta feature in which the API reruns a refused request on a different model within the same call and returns one response. The beta belongs on every request, including later ones in a conversation. In Python:

```python
client = anthropic.Anthropic()

response = client.beta.messages.create(
    model="claude-opus-5-6",
    max_tokens=1024,
    fallbacks="default",
    messages=[{"role": "user", "content": "How do I prevent buffer overflows in C?"}],
    betas=["server-side-fallback-2026-07-01"],
)
```

Your code has no retry to write, but it can still receive a refusal, for example when the fallback model declines as well.